The interactive session loop is a shell pattern for driving a Claude Managed Agents session (beta) with Anthropic's `ant` CLI. It requires `ant` 2.14.1 or later and `jq`. Process substitution holds the event stream on a file descriptor. The script waits briefly, sends its message, reads one event per line, and finally closes the descriptor. `$SID` is the session ID.

```sh
exec {stream}< <(ant beta:sessions:events stream --session-id "$SID" \
  --transform '{type,text:content.#(type=="text").text,err:error.message}' --format jsonl)
sleep 1
ant beta:sessions:events send --session-id "$SID" \
  --event '{type: user.message, content: [{type: text, text: "Summarize X"}]}' > /dev/null
while IFS= read -r -u "$stream" event; do
  case $(jq -r .type <<<"$event") in
    session.status_idle|session.status_terminated) break ;;
  esac
done
exec {stream}<&-
```